# Where are your bytes? Picking an upload form in the Anthropic TypeScript SDK

A call to `client.files.upload()` in the Anthropic TypeScript SDK (`@anthropic-ai/sdk`) takes its content through the `file` parameter. Four forms work there: a `File`, a `Response` from the built-in `fetch`, an `fs.ReadStream`, and whatever the `toFile` helper returns. Where the data currently lives usually settles the choice.

| The data is... | Pass this | Content type the SDK sends |
|---|---|---|
| at a URL | the `Response` from `fetch` | the type that the response already has |
| in a web `File` | the `File` | the type that the file already has, settable in `new File()` |
| on disk (Node `fs`) | a read stream, bare or wrapped in `toFile()` | `application/octet-stream` when bare, or the `type` given to `toFile()` |
| in a `Buffer` or `Uint8Array` | the result of `toFile()` | the `type` given to `toFile()` |

Any upload that carries no type goes out as `application/octet-stream`, so wrap the data when the type matters. `toFile` is a named export and has to be awaited:

```typescript
import fs from "node:fs";
import Anthropic, { toFile } from "@anthropic-ai/sdk";

const client = new Anthropic();

await client.files.upload({
  file: await toFile(fs.createReadStream("/path/to/file"), undefined, {
    type: "application/json"
  })
});

await client.files.upload({
  file: await toFile(new Uint8Array([0, 1, 2]), "file", { type: "text/plain" })
});
```

The `type` option goes in the third argument. The second argument is `"file"` in the byte-array call and `undefined` in the stream call.

Think twice before wrapping these calls in a retry loop of your own. With default settings, the SDK already tries again up to twice, making three attempts in total, after connection errors, timeouts, 408 Request Timeout, 409 Conflict, 429 Too Many Requests and 5xx server errors.